# How to delete a Skill through the Claude API with curl

These steps remove one Skill with the Claude API's Delete Skill endpoint, `DELETE /v1/skills/{skill_id}`, called at `api.anthropic.com`.

**1. Set two shell variables.** Put the ID of the Skill in `SKILL_ID` and your API key in `ANTHROPIC_API_KEY`.

**2. Send the request.** The option `-X DELETE` selects the HTTP method, and the key travels as a bearer token in the `Authorization` header.

```bash
curl https://api.anthropic.com/v1/skills/$SKILL_ID \
    -X DELETE \
    -H 'anthropic-version: 2026-10-21' \
    -H "Authorization: Bearer $ANTHROPIC_API_KEY"
```

**3. Confirm the result.** A successful call has HTTP status 200 and a short JSON body like this one:

```json
{
  "id": "skill_01JAbcdefghijklmnopqrstuvw",
  "skill_id": "skill_01JAbcdefghijklmnopqrstuvw",
  "type": "skill_deleted"
}
```

The `type` value `"skill_deleted"` marks the object as the record of a deleted Skill, and `skill_id` tells you which Skill it was.

**4. Look up the error code if the call fails.** The Delete Skill endpoint lists two error codes of its own, and each arrives with HTTP status 400:

- `claude_code_key_creator_not_member`
- `organization_on_hold`

You find the code in the response body, as the value of `error.details.error_code`. Both share status 400, so the status line alone does not tell you which of the two you received. These codes are not the only possible failures: like every method of the Claude API, Delete Skill can also return the general HTTP errors.